When an episode finishes transcribing, a podcast studio's agent should announce it in Slack. The developer stores the channel's incoming-webhook URL as a vault environment variable on Claude Managed Agents, has the agent `curl` it, and no message arrives.

The cause is where the secret sits. An `environment_variable` credential shows up in the sandbox as an opaque placeholder, and the real value is swapped in as the request leaves. That substitution covers request headers and body only. A secret embedded in the URL path is never substituted, and Slack's incoming-webhook URLs keep their secret in the path, so they can't be vaulted. The same holds for any path-secret endpoint.

Header-based auth is the fix. For Slack, the developer vaults a bot token, lists Slack's API host in the credential's `allowed_hosts`, and has the agent call `chat.postMessage` with the placeholder in the `Authorization` header.